An empty value in a Claude Tag Activity Feed event doesn't mean that a domain entry matches nothing. When the entry covers every port, `ports` is empty, and when it covers every method, `methods` is empty; otherwise each names the entry's values. A long port list that was cut is marked by `ports_truncated` being `true`. All three appear on `ccr_agent_proxy_rule_created` and `ccr_agent_proxy_rule_updated`. One exception applies: a customer-managed encryption key, or a failed check for one, empties fields such as `methods` in any case. The Claude Tag API (beta) serves Claude Enterprise organizations only.